Freeing people to concentrate on more strategic and creative problems is the purpose Anthropic gives for letting them hand work over to Claude. The work being handed over is the manual effort of producing something useful, like a document or spreadsheet. The product that takes this delegation is a knowledge work agent that Anthropic described as new on June 5, 2026: Claude Cowork.